**Timeline of an automatic raise, as seen in `anthropic_beta_effective_spend_limits`**

The data source `anthropic_beta_effective_spend_limits` in the public beta Anthropic Terraform provider reports members' effective spend limits as rows in `items`. An automatic raise is a higher per-user limit set by the automatic approval of a spend-limit increase request, and each row's `auto_raise` attribute describes it.

**Without a raise.** The row's `auto_raise` is `null`. It mirrors the `auto_raise` of the limit that `spend_limit_id` identifies, and it is filled only when two conditions hold: `source` is the member's own per-user limit (type `user`), and that limit has an automatic raise.

**Approval.** A spend-limit increase request is approved automatically and sets the limit. The request's tagged ID, of the form `slir_...`, appears in `auto_raise.spend_limit_increase_request_id`.

**Expiry.** The raise expires at the start of the limit's next period. That moment is recorded in `auto_raise.expires_at` as an RFC 3339 datetime.

**Between expiry and revert.** The limit keeps its raised amount until Anthropic reverts it some time later. A row read during this interval shows an `expires_at` that lies in the past.

**Revert.** The outcome is described ahead of time in `auto_raise.reverts_to`, which has two variants:

- `amount` restores the member's earlier per-user limit. Its nested `amount` string holds the limit the member had before the raise, as a non-negative integer decimal string in the minor unit of the limit's `currency`.
- `inherited` removes the limit, so that an inherited one applies again.